Making the settings file of a Zoom Meeting SDK for Windows project part of the Visual Studio project takes one entry in the `.vcxproj`. Inside an `<ItemGroup>`, the entry `<None Include="config.json">` includes the file, and the nested `<CopyToOutputDirectory>PreserveNewest</CopyToOutputDirectory>` sets how it is copied to the output directory. This inclusion is the first of three requirements placed on `config.json` by the Zoom plugin's `zoom-meeting-sdk-windows` skill.